On a laptop, a dental lab's order-tracking team fetches Anthropic's latest signed log statement without trouble. In CI the same shell script returns `400`. The pipeline never sets the variable that the script uses for its version header, so the value goes out blank.

Endpoints of the Access Transparency transparency log (beta) live under `https://api.anthropic.com/v1/compliance/transparency_log/` and authenticate like every Compliance API request. The Compliance Access Key travels in `x-api-key`, and an `anthropic-version` header accompanies it. A version value that is empty, or that is not an available version, yields `400`. So does calling while the Compliance API is not enabled for the organization, which is worth ruling out next.

This request for the latest signed checkpoint sets both headers:

```bash
curl --fail-with-body -sS \
  "https://api.anthropic.com/v1/compliance/transparency_log/checkpoint" \
  -H "x-api-key: $ANTHROPIC_COMPLIANCE_ACCESS_KEY" \
  -H "anthropic-version: 2026-10-21"
```